On the last day of the month, a junior accountant at a consulting firm finds wages earned but unpaid, an insurance policy paid in advance and laptops whose cost has not yet been expensed for the period. The first three of eight period-end adjustments in the financial-statements skill, from Anthropic's knowledge-work-plugins finance plugin, address these cases. Accruals record expenses incurred but not yet paid; the skill names AP (accounts payable), payroll and interest accruals, so the wages belong here. Deferrals adjust prepaid expenses, deferred revenue and deferred costs for the period, which covers the insurance. Depreciation and amortization is booked periodically from the fixed asset and intangible schedules, which is where he finds the laptop charge. The skill says qualified financial professionals should review statements before reporting or filing.